Tidying a memo before passing it up, a student is tempted to remove the little bracketed labels after each citation because they clutter the page. His supervisor has limited time and must decide which citations to check first.

The memo skill of the legal-clinic plugin in Anthropic's claude-for-legal repository says these source tags must never be stripped or collapsed, because they are the supervisor's fastest signal about which citations to verify. According to the skill, citations tagged `verify`, meaning `[web search — verify]` and `[model knowledge — verify]`, carry higher fabrication risk than citations retrieved by a research tool, such as those tagged `[Westlaw]` or `[CourtListener]`. The `verify` ones should be checked first. The student leaves every tag in place, and the supervisor begins her review with the citations that carry `verify`.